**Q: If I set up a private Slack channel with Claude Tag the way Hema Thanki did, I assume its reach is limited to what it's been granted?**

That matches her setup as Anthropic described it on August 28, 2026. Thanki, on Anthropic's product marketing team, keeps a private Slack channel with Claude and makes requests in separate threads, @-mentioning Claude as she would a colleague. Claude's access there is deliberately scoped: it works only from the channels and documents it has been granted, and it lets her know when it lacks access to a resource. In that channel, Claude reads whatever she pastes or attaches, searches the Slack workspace and public documentation, and works in the background, posting a progress checklist that it updates as it goes.